**Q: Hi! I wanted to show a teammate what Claude did in my cloud session, but I can't share it. Cloud sessions are definitely on for us, and we're under the unified HIPAA configuration. Who do I ask?**

Ask an Owner of your Claude Enterprise organization. Session sharing is controlled separately from cloud sessions: under the unified HIPAA configuration it stays off even when cloud sessions themselves are enabled.

The Owner turns on **Share cloud sessions**, which is found at **Organization settings > Data and privacy**, a different page from the **Organization settings > Claude Code** page that holds the **Cloud sessions** toggle. Until that happens, a Claude Code cloud session can't be shared.